**Q: Users type a product name and Claude returns a one-line description. It feels slow and costs more than I'd like. Any quick lever?**

Try `low` effort. The effort parameter controls how many tokens Claude spends on a response, and for simple or speed-sensitive tasks like yours, `low` can significantly reduce both response time and cost. The trade is that lower levels give up some capability, so check the output on your own examples before you deploy. On a model that supports effort, the change in a Messages API call with the Python SDK is one argument:

```python
client = anthropic.Anthropic()

response = client.messages.create(
    model="claude-sonnet-5",
    max_tokens=4096,
    messages=[{"role": "user", "content": "Describe in one line: steel water bottle"}],
    output_config={"effort": "low"},
)
```